**Surely two hours of `max_jwt_lifetime_seconds` is plenty for an Azure Functions app calling Claude? My Anthropic tokens only last ten minutes.**

Those are two different lifetimes. `token_lifetime_seconds` on the federation rule sets how long the Anthropic access token lasts. `max_jwt_lifetime_seconds` on the federation issuer caps the lifetime of the incoming Entra token, and Azure managed identity tokens carry up to 24 hours between `iat` and `exp`.

Neither the Connect workload wizard's `7500` nor the 1-hour default is large enough, so the Workload Identity Federation exchange fails with `401` `Authentication failed`. Edit the issuer on the **Issuers** tab of the Workload identity page in the Claude Console, or through the Admin API, and set:

```json
"max_jwt_lifetime_seconds": 86400
```

The longer limit also keeps a leaked Entra token exchangeable for longer. Disable the federation rule if a token leaks.